**Create Skill Version on Google Cloud (Anthropic managed)**

On Google Cloud (Anthropic managed), Create Skill Version is called through `claude.googleapis.com`, with the project and workspace ID written into the URL and the location set to `global`. The request posts `files[]` form data to create the new skill version, and its bearer token comes from `gcloud auth application-default print-access-token`.

```bash
curl https://claude.googleapis.com/v1/projects/$ANTHROPIC_GOOGLE_CLOUD_PROJECT/locations/global/workspaces/$ANTHROPIC_GOOGLE_CLOUD_WORKSPACE_ID/invoke/v1/skills/$SKILL_ID/versions \
    -H 'Content-Type: multipart/form-data' \
    -H 'anthropic-version: 2026-10-21' \
    -H "Authorization: Bearer $(gcloud auth application-default print-access-token)" \
    -F 'files[]=@/path/to/file'
```